A translation agency lost a finished glossary-import script one evening. Its Claude Haiku 4.5 agent had the solution worked out and asked a stronger model for a last look, but the session closed during the wait with nothing on disk.

That last look comes from the advisor tool, the beta feature (header `advisor-tool-2026-03-01`) in which an executor model consults an advisor model mid-generation. Anthropic's Haiku coding prompt, which replaces the standard blocks on predominantly coding or write workloads, orders the ending so that saving happens first:

```text
- When you believe the task is complete. BEFORE this call, make your deliverable durable: write the file, save the result, commit the change. The advisor call takes time; if the session ends during it, a durable result persists and an unwritten one doesn't.
```

Under this instruction the agent writes or commits the script, then requests the completion review. An interrupted consult leaves the saved script intact.